The ip-legal practice profile (CLAUDE.md) gives the ip-clause-review skill in anthropics/claude-for-legal three pieces of information. The first is the jurisdiction footprint, the second is who approves deviations and at what severity, and the third is the work-product header to prepend to outputs. The skill explains why the footprint matters: it affects whether moral rights waivers are enforceable, whether work-for-hire applies, whether implied assignment fills a gap, and how broad license grants can be.